A turn in Claude Managed Agents finishes over an SSE stream, but an MCP tool call is a single request followed by a single response. Bridging the two requires a tool that follows the stream to idle while the call is still open. In Anthropic's TypeScript MCP server quickstart for Managed Agents (`mcp-server-typescript` in the claude-quickstarts repository), that bridge is `wait_for_idle`. The server's other eight tools need no such shim, since each wraps a Managed Agents endpoint 1:1.